**Chaining subagents in Claude Code**

Chaining subagents means asking Claude to use subagents in sequence for a multi-step workflow in Claude Code. A subagent is a specialized assistant with its own context window. Each one completes its task and returns the results to Claude, and Claude passes the relevant context on to the next one. This prompt chains two of them:

```text
Use the code-reviewer subagent to find performance issues, then use the optimizer subagent to fix them
```